A retired schoolteacher who took up golf last spring wants a real instructor. She is a beginner, she does not want to drive far, and she is free only on weekday mornings. She already uses Claude and wonders whether it can help her look for someone suitable.

PGA – Play Golf is an app listed among the plugins in the Claude marketplace, under the tagline "Find a golf coach." It helps a person get personalized coaching from a PGA of America Golf Professional, and it matches coaches on four things: goals, skill level, location and schedule. Those four cover what the teacher cares about. To start, she opens the listing at claude.com/marketplace/plugins/pga-play-golf and selects "Add to Claude."